**Steadybit and its Claude connector**

Steadybit is a reliability and chaos engineering platform. It has a connector listed in the Claude marketplace, where the listing sums up its purpose in one line: "Find reliability risks in your systems: design, run, and analyze chaos experiments." The connector therefore covers three stages of work with chaos experiments, namely planning them, executing them and examining what they produced.